**Q: Which flows can `/add-commerce-flow` add?**

Ten, split evenly between the two agent roles in the anthropics/commerce-agents reference. The five shopping flows are `search-discovery`, `planning-goals`, `purchase-research`, `memory-personalization` and `customer-care`. The five merchant flows are `performance-insights`, `catalog-listings`, `inventory-operations`, `pricing-promotions` and `marketing-campaigns`. A shopping flow goes into a shopping agent, and a merchant flow goes into a merchant agent.

If you run this commerce-builder plugin command in Claude Code without a recognized flow name, its instructions tell Claude to list all ten flows with one line each, keeping shopping and merchant flows separate, and then ask which one you want.